**Q: Our team wants to track how long each agent session runs and how many tokens it uses. Does the Managed Agents session object on Amazon Bedrock expose any of that?**

Yes, in two fields of the session object (beta). `stats` holds timing statistics such as `active_seconds` and `duration_seconds`, and `usage` holds cumulative token usage for the session. In the example response, `usage` includes input, output, cache read and cache creation tokens, a `list_cost` with `amount` and `currency`, and counts of web fetch and web search requests under `server_tool_use`.

```json
"stats": {"active_seconds": 0, "duration_seconds": 0},
"usage": {
  "active_seconds": 0,
  "cache_creation": {"ephemeral_1h_input_tokens": 0, "ephemeral_5m_input_tokens": 0},
  "cache_read_input_tokens": 0,
  "input_tokens": 0,
  "list_cost": {"amount": "2500", "currency": "USD"},
  "output_tokens": 0,
  "server_tool_use": {"web_fetch_requests": 0, "web_search_requests": 3}
}
```